**Why does a trusted-devices project fail when I read its tags?**

*One of our claude.ai projects is protected with trusted devices. My script reads cost tags from the others fine, but this one gives a `404`. I've checked the ID three times. Is this a bug?*

That's the expected response. The Admin API's project tag endpoints return a `404` error for any claude.ai project protected with trusted devices, so a correct ID won't change the result. The same holds if your script tries to set the project's tags.

Those endpoints, in beta for eligible Claude Enterprise organizations, manage labels such as `cost_code` that classify usage and cost. Protection with trusted devices is a different matter from a project being private: an Admin API key can read and set project tags on private projects.